**`query_source` and `query_source_safe` in Claude Code**

On the `claude_code.llm_request` span of Claude Code's beta tracing, `query_source` names the subsystem that issued the request, such as `repl_main_thread` or a subagent name. It is gated by `ENABLE_BETA_TRACING_DETAILED`, as is `response.has_tool_call`, which is `true` when the response contained tool-use blocks. `query_source_safe` is a bounded version that is emitted whether or not detailed beta tracing is active. In it, `:` becomes `.`, user-named agents appear as `agent.custom`, and typical values are `repl_main_thread` or `agent.builtin.general-purpose`.